A marketing director with a launch date approaching wants a yes or no on whether her fitness app's name is too close to an existing brand. The `/ip-legal:clearance` trademark skill in Anthropic's claude-for-legal repository has Claude produce a flag, not a verdict, for each likelihood-of-confusion factor, saying what cuts each way and where the uncertainty lies. It lists eight:

1. Similarity of marks, with sight, sound and meaning considered together.
2. Similarity of goods or services.
3. Channels of trade.
4. Sophistication of consumers.
5. Strength of the prior mark found.
6. Intent to trade on goodwill.
7. Actual confusion, such as misdirected inquiries, surveys, reviews or social posts.
8. Likelihood of expansion (bridge-the-gap), meaning whether either user is likely to move into the other's lane.

A registered trademark attorney evaluates before anyone adopts, files or invests in the mark.